**`thinking-display-updates-2026-08-18`: what happens without it, and where Bedrock takes it**

`thinking-display-updates-2026-08-18` is the beta that thinking `display: "updates"` depends on. That value returns the text of progress updates, Claude's notes between tool calls on supported models such as Claude Sonnet 5.6. Leave the beta out and the API treats `"updates"` like any unknown value, answering with a 400 `invalid_request_error`. Amazon Bedrock (bedrock-runtime) reads the beta from the `anthropic_beta` array of the request body:

```json
{ "anthropic_beta": ["thinking-display-updates-2026-08-18"] }
```